Before a Claude plugin is pushed to GitHub and submitted to Anthropic's directory, its developer needs to try it from the working copy and catch syntax and schema errors locally. Both jobs are done with Claude Code, so installing it is a prerequisite for building a plugin this way. For a plugin folder named `expense-reports`, testing and validation look like this:

```bash
# Test: start a session with the plugin loaded
claude --plugin-dir ./expense-reports

# Validate: check for syntax and schema errors
claude plugin validate ./expense-reports
```

Passing locally doesn't cover the directory's README, license, and name checks, which the developer portal runs.